In the Claude Agent SDK, `acceptEdits` mode auto-approves two groups of operations. The first is file edits made with the Edit, Write, and NotebookEdit tools. The second is the filesystem commands `mkdir`, `touch`, `rm`, `rmdir`, `mv`, `cp`, and `sed`. For both groups, the approval covers only paths inside the working directory or inside a directory you add. The option for adding a directory is `add_dirs` in Python and `additionalDirectories` in TypeScript.